**Checking availability before planning a project**

A technical lead at a logistics startup is scoping next quarter's work. One proposal has an agent process a large set of supplier contracts by fanning the job out to many other agents. Before he commits, he wants to know whether the capability has shipped, how mature it is, and what his team needs in order to reach it.

The capability is dynamic workflows for Claude Managed Agents, in which an agent writes a program that sends out many agents in phases and merges the results. Anthropic released it on October 9, 2026, in beta on the Claude Platform, for API accounts. It is offered under this header:

```
managed-agents-2026-04-01
```

The date in the header's name differs from the release date, so he notes both in the plan: header `managed-agents-2026-04-01`, released October 9, 2026, status beta.